**Who calls the external API in an MCP application?**

When an application uses the Model Context Protocol (MCP) with Claude to answer "What repositories do I have?", some component must contact GitHub's API. The repository data then has to be packaged as a `CallToolResult`, the MCP message that carries a tool's execution results, and returned by way of the MCP client to your own server. Both the call to the external service and the packaging are done by the MCP server.